**Why an untyped commit goes missing from the Python SDK changelog**

A commit subject without a type does not appear in the changelog sections of the Anthropic SDK for Python, because those sections drop untyped subjects. The release tooling in anthropics/anthropic-sdk-python is release-please, and commit subjects are what drive it. Contributors therefore start a subject with a type and a scope, for example `fix(client):`, `feat(tools):` or `chore(internal):`. The repository's CLAUDE.md calls this format Conventional Commits with a scope.